Fallback positions and standard contract terms apply to more than one vendor negotiation, so a procurement team wants them on hand each time a contract comes up for renewal. Claude Cowork can keep them attached across all renewals as it prepares redline tables and negotiation briefs. The way to get this is to create a Cowork project from the procurement folder.